**`Content-Type`, `Cache-Control` and `Content-Disposition` on an Artifact version download**

These three headers accompany the response to `GET /v1/compliance/apps/code/artifacts/{artifact_id}/versions/{version_id}` in the Claude Compliance API. `Content-Type` is `application/zip` for a ZIP archive and otherwise the stored MIME type. `Cache-Control` is `no-store, private`. `Content-Disposition` follows RFC 5987:

```
Content-Disposition: attachment; filename*=utf-8''<name>
```

Here `<name>` is `{artifact_id}-{version_id}.zip` for a ZIP archive. In every other case it is `{artifact_id}-{version_id}.txt`, whatever the content is.